An organization can let the whole Slack workspace use Claude, limit use to members of its Claude organization, or, on the Claude Enterprise plan, admit only members whose role permits it. One choice governs both mentioning @Claude in channels and messaging it directly. The control is the Member Access setting for Claude Tag (beta, Team and Enterprise plans), located under **Organization settings > Claude Tag**.